Remote Control, the Claude Code feature that connects claude.ai/code or the Claude mobile app to a session on your machine, is unavailable in several configurations. It can't be used when you run Claude Code with Amazon Bedrock, Google Cloud's Agent Platform or Microsoft Foundry. It is also not available when you sign in through an enterprise Claude apps gateway.